A developer at a shipping-container leasing firm is writing the footnote that tells users what the new transcript browser cannot show. The browser reads from the Compliance API session endpoints, available to Claude Enterprise organizations, and the footnote needs four entries.

- Claude Code sessions authenticated with a Claude Console Developer API key, or run through a third-party cloud platform such as Amazon Bedrock.
- Claude Code cloud sessions, unless they belong to a project in the new projects experience.
- In organizations with HIPAA readiness enabled, local sessions (those on users' machines) from any product other than Cowork and Claude Code.
- Local sessions for which zero data retention (ZDR) is in effect.

None of these sessions come back from the endpoints, so a blank result in the browser does not prove that no conversation with Claude took place.